When every bounding box from the Claude API lands off target after rescaling and nothing reports a failure, check which resolution tier the rescaling code assumed. Claude models have tier-specific image limits, and computing the processed size with the wrong set silently moves all coordinates. A standard-tier model calls for 1568 as both the edge limit and the visual token limit, while a high-resolution-tier model takes 2576 and 4784. A Python resize helper receives these as `max_edge` and `max_tokens`:

```python
max_edge, max_tokens = 1568, 1568  # called a standard-tier model
max_edge, max_tokens = 2576, 4784  # called a high-resolution-tier model
```